**One headers helper script for several servers**

Several `managedMcpServers` entries in Claude Desktop on 3P can share a single `headersHelper` script, the script that writes an auth header to stdout as JSON. The script learns which entry it is running for from its environment: the entry's `name` is normally available in `CLAUDE_CODE_MCP_SERVER_NAME`. Safe handling has three parts. The variable is double-quoted, checked against known names, and never handed on to another command.

```sh
if [ "$CLAUDE_CODE_MCP_SERVER_NAME" = "search-tavily" ]; then
  echo '{"Authorization": "Bearer <api key>"}'
fi
```